Does a garden-center chain need six credentials to confirm that Anthropic's access records for its six stores were never edited? Its plant-care chatbot runs on Claude with each store as a child organization, and the developer would rather not manage a secret per store.

One parent-organization key is enough. The Access Transparency transparency log (beta, for eligible customers) is a signed, append-only record of access events read through the Compliance API, and a parent key can read the log of any enrolled child organization. Each request picks the store by passing `organization_id`, along with the `x-api-key` and `anthropic-version` headers.

The single key does not merge the work into one check. Every child has its own log, origin, and saved checkpoint (the signed statement of the log's contents kept from an earlier run), so the developer runs six separate verifications, each with its own state.